In the issuer URL `https://login.microsoftonline.com/<TENANT_ID>/v2.0`, the placeholder ties a v2.0 Microsoft Entra token to one tenant. The same value is repeated in the token's `tid` claim, which an Anthropic federation rule for the Claude API can match as an extra layer of defense, although the issuer has already fixed the tenant. That value is your Entra tenant ID, a prerequisite for the setup, and you copy it from the Azure portal at **Microsoft Entra ID → Overview → Tenant ID**.